**Q: Do I have to go through our Claude Console workspaces one by one to audit every app registered for App Attest?**

No, one page shows them all. The App integrations page at `platform.claude.com/keys/app-integrations` lists integrations across every workspace in your organization. An app integration is the registration that lets an iOS or macOS app call the Claude API with App Attest, and each one belongs to a single workspace.

Read the **Workspace** column to see which workspace an integration belongs to. When you care about only one workspace, select it in the **Workspace** filter and the list narrows to that workspace's integrations.